Starting a task from the team's context is possible for Claude when it is able to read the channel where the team works. Claude Tag has that ability for the channels it is in. This supports the habit of treating Claude Tag as a colleague: a person asks it in the place where they would ask a teammate, and Claude has the channel to draw on from the outset.